**Order of entries in a Claude Code fallback model chain**

A fallback model chain is a list of backup models for Claude Code, set for one session with the `--fallback-model` flag or persistently with the `fallbackModel` setting. When a request fails over, Claude Code tries each entry in order until one accepts it. An entry that can't be reached either, such as a retired model pinned in settings, fails over to the next entry the same way.

```bash
claude --fallback-model sonnet,haiku
```

With this chain, Claude Code tries `sonnet` first and moves on to `haiku` if `sonnet` can't be reached.